**Authorization server connection (Claude Tag)**

An authorization server connection is one of the options in Claude Tag's federated agent access. It links Claude to an OAuth 2.0 authorization server that your organization runs. Claude presents a short-lived identity token to that server, the server answers with one of your own access tokens, and Claude then uses the access token to call your APIs. The admin console lists these connections under **Authorization servers** on the **Federated agent access** page.